For authoritative rules on Model Context Protocol (MCP) tool schemas, the current MCP specification and its changelog are the places to look. The accepted design for aligning those schemas with JSON Schema 2020-12 survives as a separate historical record, which does not track anything the protocol changed afterward. That record is SEP-2106, a Standards Track proposal created on 2026-01-06 and now in Final status, whose full title is "Tools `inputSchema` & `outputSchema` Conform to JSON Schema 2020-12".